A developer who wants Zoom meeting video inside their own Win32 window, without drawing any frames, can let the Zoom Meeting SDK for Windows handle the pixels. Inside the app's window the SDK adds a child HWND, and D3D11 rendering by the SDK fills that child window with video. To decide where each video element appears, the app passes a rectangle through `SetPos(RECT)`. The Meeting SDK (Windows) skill of the partner-built Zoom plugin calls this arrangement SDK-rendered and ties it to `ICustomizedVideoContainer`.